`Upload` is the type that describes a file to send to the Claude API in the Anthropic Rust SDK (in beta). `Upload::from_path()` builds one from a file on disk and is awaited, while `Upload::from_bytes()` builds one from data in memory plus a file name. Either can be followed by `content_type()`. Pass the result to `client.files().upload()`, and then refer to the returned file's ID in a message through `DocumentBlockParam::from_file_id()`.

```rust
// From disk:
let upload = Upload::from_path("report.pdf")
    .await?
    .content_type("application/pdf");
// Or, from memory:
let upload = Upload::from_bytes("Crabs walk sideways.", "notes.txt").content_type("text/plain");

let file = client.files().upload(upload).await?;
let document = DocumentBlockParam::from_file_id(&file.id);
```